**I'm still on Claude Opus 5. Do these thinking prefix checks apply to me?**

On the Claude API, they don't. Claude Opus 5 doesn't run the prefix check, and the check doesn't cover the thinking blocks it produced.

The prefix check tests whether `system`, `tools`, or earlier messages changed after a thinking block was written. Two conditions must both hold for it to apply: a model with preserved thinking produced the block, and the request goes to one of those models. They are Claude Fable 5.2, Claude Fable 5.1, Claude Mythos 5.2, Claude Mythos 5.1, Claude Opus 5.6, Claude Opus 5.5, Claude Sonnet 5.6, Claude Sonnet 5.5, and Claude Haiku 5.5.